**Worked example: retrying a Claude API answer that ran out of room**

A scheduling assistant sends Claude a hard planning problem with thinking on. The response has `stop_reason` set to `max_tokens`, meaning that thinking and text together hit the limit, and its `content` holds a `thinking` block with no answer after it.

The retry code appends that partial turn to `messages` and resends at once. The Claude API rejects the request with a 400:

```text
messages.{i}: The final block in an assistant message cannot be `thinking`.
```

The request now closes on an assistant message that ends in thinking, which is the typical result of a cut-off response. Two repairs work. The developer can append a `user` message after the partial turn, or can discard the partial turn and repeat the request with a larger `max_tokens`. She picks the second.

She also wants to know why the limit was reached when so little text appeared. First she confirms that Claude thought, by finding the `thinking` block in `content` and reading `usage.output_tokens_details.thinking_tokens`. That field accounts for nearly all of the output tokens. The gap is expected, because the full thinking counts as output although the response carries only a summary of it, or no text at all.

To learn whether the long reasoning came from a misread prompt, she sends the same request again with `display` set to `"summarized"` in `thinking`. The summary shows Claude weighing two readings of one ambiguous constraint, so she rewrites that sentence. Had the request not needed the reasoning, lowering effort would have been the fix instead of raising the limit.